A book club organizer uses a reading list app that Claude built for her. When she wants ideas for next month, she copies her saved titles into a separate chat, asks for suggestions and types the answers back in by hand.

The app can do that work itself. An artifact, the interactive app that Claude builds in a conversation, is able to call Claude directly and is not limited to displaying static content. That lets it analyze what she has saved, generate personalized suggestions, write custom text or respond to what she is doing in the app. She can tell Claude, "Have the app call Claude to look at my saved books and suggest next month's pick." The suggestion then appears inside her tool, without the copying back and forth.